**I'm confused. If Google Cloud IAM is what controls access to our Claude agents, doesn't removing that access control whether they run?**

Controlling access and stopping work are separate things here. Google Cloud IAM is indeed the access control for Claude Managed Agents (beta) on Claude Models on Google Cloud (Anthropic managed). Removing access through IAM, however, does not stop a session that is already running, and it does not stop a scheduled deployment, which starts sessions on a schedule.

To halt a session, send it a `user.interrupt` event. To halt a schedule, pause the deployment, which blocks new scheduled runs while still allowing manual ones, or archive it, which ends the schedule permanently.